An attempt is the unit of accounting in server-side fallback, the beta Claude Messages API feature that retries a refused request on another model. Each model that runs the request makes one attempt. For cost, every attempt is billed at the prices of the model that ran it. For rate limits, every attempt counts against the limits of that same model. A request that passes from the requested model to a fallback model is therefore counted under two models.